**`escape_clock` and `escape_clock_unknown`**

`escape_clock` is a timestamp with zone, or null, in the quality register record of Anthropic's claude-for-manufacturing plugin. It holds the `notification_deadline` of the NCR (nonconformance report). It is null in two cases: there is no escape, or the contractual window is unknown. The required boolean `escape_clock_unknown` is true when parts reached a customer and no window could be computed. With a known deadline, the row looks like this:

```yaml
escape_clock: 2026-08-14T09:20:00-04:00
escape_clock_unknown: false
```